A pharmacology study aid built on the Claude API gets a reply that contains a `fallback` block, with reasoning and an unanswered tool request ahead of it. The developer's rule so far has been "resend every block untouched," and it is unclear whether pruning this turn would harm later reasoning.

Here pruning is expected, and it is compatible with preserved thinking, the mechanism that verifies replayed `thinking` blocks against the earlier conversation. Locate the final `fallback` block in the turn and leave out these blocks that come before it:

- `thinking`
- `redacted_thinking`
- client-side `tool_use`
- unpaired `server_tool_use`

Do this from the first time the turn is sent back, not several requests later. The `fallback` block itself stays where it appeared. Anthropic's guidance on refusals and fallback carries the full list of blocks to omit.